After a news site's fact-checking team moved its archive search tools to a new hostname, a developer updated the URL on the research agent and tried to save it. The request was rejected with a `400` status.

On self-hosted Claude Managed Agents, the archive search is a Model Context Protocol (MCP) server, a service that gives agents tools. Saving an agent whose MCP server host isn't on the allowlist returns a `400` error with this message, where `{host}` stands for the rejected host:

```
MCP server URL host "{host}" is not allowed
```

The allowlist holds exact hostnames, so the old entry doesn't match the new name, even if the new name is a subdomain of it. The developer adds the new hostname to `mcp.allowed_hostnames` in the settings file, applies the change, and saves the agent again.